**Q: Why bring in another agent to review code from a Claude Code loop? Couldn't the agent that wrote it just look it over?**

The Claude Code team recommends a second agent for code reviews because a reviewer with fresh context is less biased and is not influenced by the main agent's reasoning. In the team's words, from its June 30, 2026 article on loop engineering, "Loops that write code need loops that check it." The article names two options for this review step: Claude Code's built-in `/code-review` skill, or Code Review for GitHub. The recommendation is part of the team's broader guidance on maintaining code quality when agents repeat cycles of work.